An automatic update could end a long job that Claude had started in a local Code session on Windows. To stop that, the app began launching those jobs differently, so that updates hold off and wait for them. The Claude Desktop release that brought this was v19.56994.1, dated 2026-12-22, which listed it among its Code changes.